**Q: I've heard that the TRES Finance plugin for Claude Code writes ERP rules straight into TRES as soon as it generates them. True?**

No. The `tres-erp-rule-suggestions` skill applies rules via `upsertRule` only after approval. It guides users through creating ERP (enterprise resource planning) accounting rules for crypto organizations. To begin, it fetches wallets, the chart of accounts, existing rules and transaction profiles via the TRES MCP (Model Context Protocol) connector. From that data it proposes a layered rule set, with inventory, behavioral and fee/gain-loss layers, aligned to the organization's cost basis mode. The proposal comes first, and `upsertRule` follows once the rules are approved.